**Q: I'm new to administering our Claude API organization and keep running into "service accounts." What are they, and do they hold access rights themselves?**

A service account in the Claude API is a named identity for something other than a person, and it exists within your organization. An account for a deployment pipeline might be called `ci-deploy-bot`. It is a pure identity, made up of a name and the organization it belongs to. Authorization lives on whatever references the service account, namely federation rules. The API represents it as a `BetaServiceAccount` object, which is what the Update Service Account endpoint (`POST /v1/organizations/service_accounts/{service_account_id}`) returns after you change the account's `description` or `organization_role`.